**Q: For the undefined `uint32_t` error with the Zoom Windows SDK, I figure one `#include <cstdint>` in main.cpp is enough. Correct?**

No, not by the Windows build-errors guide in the Zoom plugin for Claude. It requires the include in all `.h` files that include Zoom SDK headers, and also in `main.cpp` or any other `.cpp` file that includes SDK headers directly. The line goes right after `#include <windows.h>` and ahead of every SDK header:

```cpp
// YourListener.h
#pragma once
#include <windows.h>
#include <cstdint>  // CRITICAL: Must come before SDK headers!
#include <auth_service_interface.h>
```

The include is needed because the SDK headers use `uint32_t` without including `<cstdint>`, where that type is defined.